**Cases that server-side fallback doesn't cover**

An app may run on a model or platform where the Claude Messages API's beta server-side fallback isn't offered, or its developers may prefer that the SDK perform the retry after a refusal. Either condition leads to client-side fallback. An app whose own logic decides which model should receive the refused request has a different path, which Claude Platform's guidance calls "Retrying a refused request on another model." A request can't combine `fallbacks` with the client-side fallback middleware.